For weeks, a data analyst named Ravi has copied files by hand out of an author's GitHub repository to get that author's Claude Code add-ons onto his computer. He would prefer that Claude Code simply know about the whole collection.

If the repository is a plugin marketplace, Claude Code can. A marketplace is a catalog of plugins, and third-party ones are usually GitHub repositories with `.claude-plugin/marketplace.json` at the root. Ravi registers it from inside a Claude Code session by giving the repository's owner and name:

```
/plugin marketplace add <owner>/<repo>
```

Once it is added, its plugins can be installed with `/plugin install <plugin>@<marketplace-name>`. One check comes before all of this: third-party marketplaces get no review from Anthropic, so Ravi should read Claude Code's "Plugin security and trust" guidance first.